**Can I use `/written-consent` to find out whether something needs board approval in the first place, or how to deal with a conflicted director?**

Neither question is within its remit. The `/written-consent` skill in the corporate-legal plugin of Anthropic's claude-for-legal repository does not determine whether an action legally requires board approval, because that judgment belongs to the attorney. It also gives no advice on directors' fiduciary duties or on resolving a conflict of interest. The division of labor on conflicts is that the skill flags them and the attorney handles them.